**Q: After I move a behavior into a Claude for Legal skill's own instructions, I figure the matching guardrail in CLAUDE.md still has to stay even though it now looks redundant. True?**

True. The contributing guide for anthropics/claude-for-legal is explicit: "Do not remove the shared guardrails from CLAUDE.md." A plugin's CLAUDE.md is its wide safety net, and the net stays even when a skill's SKILL.md has been improved to carry the needed knowledge itself.

The guide puts the aim this way: "The goal is a skill that doesn't need the net, not a plugin without one." It describes keeping the guardrail alongside the strengthened skill as "belt and suspenders."